Extended thinking, switched on with `thinking.type: "enabled"` and a `budget_tokens` value in a Messages API request, is marked with one of two statuses on each Claude model that lists it. "Available" applies to Claude Mythos Preview, Claude Opus 4.5 and Claude Haiku 4.5. "Deprecated" applies to Claude Opus 4.6 and Claude Sonnet 4.6. Not every platform lists all five models, so a model's status on one platform does not show that another platform offers it. The feature as a whole is legacy, and Claude 4.7 and later models reject it with a 400 error.